The launch-watcher agent in Anthropic's claude-for-legal Product Counsel Plugin flags launch tickets that contain AI governance trigger keywords. These include "AI", "ML", "model", "LLM", "GPT", "Claude", "Gemini", "Copilot", "machine learning", "neural", "algorithm", "generated", "generative", "synthesized", "recommendation", "prediction", "scoring", "classification", "fine-tun", "train" and "embeddings". AI vendor names such as OpenAI, Anthropic, Google AI, Cohere or Mistral count too. Two groups are conditional: "automated" or "auto-" must be combined with a decision or action, and "personalized" or "intelligent" apply in feature descriptions.